Calibration needs to compare like with like, which depends on reviews being written against the same bar. When building a /manager-review skill in Claude Cowork, the administrator supports this by tying the skill to the document stored in the working folder. The instruction that does so requires the skill to quote the rating definitions verbatim and never to invent criteria absent from the framework.